The /draft-response skill of Anthropic's customer-support plugin starts by telling Claude to parse the user's input for six things. These are the customer, the situation type, the urgency, the channel, the relationship stage and the stakeholder level. Situation types are question, issue, escalation, announcement, negotiation, bad news, good news and follow-up. The channel is email, support ticket, chat or other, and formality is adjusted to match it. Relationship stages are new, established and frustrated/escalated. Stakeholder levels are end user, manager, executive, technical and business.